Two answers about dates received opposite verdicts in one graded run. The first dropped the specific months, May and June 2024, yet kept the launch order of Europe and then Canada, and it was marked correct. The other merged two separate releases under a single date and was marked incorrect for a critical factual error. Both verdicts came from Claude 3.5 Sonnet, the judge model in the recorded end-to-end evaluation of the Claude Cookbook's July 2024 guide on retrieval augmented generation (RAG).